An engineering manager must estimate how much work it would take to wrap Zoom's document features in her team's client library, so she needs to know how large the interface is. The Zoom plugin in Anthropic's knowledge-work-plugins repository gives the count in its Zoom Docs API reference: 16 endpoint operations spread across 11 path templates and grouped under 6 tags, a tag being a category of related operations.

File Management is the largest tag, with 5 operations, followed by Collaborator with 4. Export, General Access and Import have 2 operations each, and File Uploads has 1. The operations outnumber the paths because some paths accept several methods. For example, `/docs/files/{fileId}` takes DELETE, GET and PATCH. She can size the work tag by tag from these figures.